Content that the Messages API can't accept, whether a URL, a file, a document, or an image, can cost a subagent all the scripts on its thread. In Claude Managed Agents (beta) with async tools, the server ends those scripts and gives each of their open calls a result with `is_error` set to `true`, including calls that wait on you. The event behind this is an `exhausted` error, a `session.error` whose `retry_status` has the type `exhausted`. For a subagent it isn't a stop, although an error about the same content is one on the primary thread.